**We turned on HIPAA readiness last year. Can that same organization now add Enterprise Frontier Safeguards?**

It can't. HIPAA readiness being on disqualifies an organization from getting Enterprise Frontier Safeguards (EFS, in beta), so EFS needs an organization without that setting.

Keep two things apart here: the HIPAA readiness setting and the Business Associate Agreement (BAA) with Anthropic that it requires. On Claude Models on Google Cloud (Anthropic managed), merely having a BAA doesn't stop you from using EFS. That differs on two other platforms, where a BAA does rule EFS out. Even where EFS is allowed, the BAA doesn't cover it, so never send protected health information to an EFS workspace.